**What a federation rule must declare in Terraform**

Five things must be stated to declare an Anthropic federation rule: the issuer (`issuer_id`), the conditions on the verified JWT (`match`), a slug (`name`), the OAuth scopes (`oauth_scope`) and the identity that tokens act as (`target`). Workspace selection (`workspace_id`, `applies_to_all_workspaces`), destroy protection (`deletion_protection`), token lifetime (`token_lifetime_seconds`) and a free-text `description` are in the optional group, with the condition that `workspace_id` is needed unless `applies_to_all_workspaces` is `true`. These make up the argument schema of `anthropic_federation_rule` in the Anthropic Terraform provider, which is in public beta.